A student building a calendar helper lets each person sign in with their own Zoom account. She puts the person's ID in the request path and gets an invalid token error, although the token is brand new.

The cause is the `me` keyword, which stands in for `userId` in Zoom REST API paths. The `build-zoom-rest-api-app` skill of the Zoom plugin (anthropics/knowledge-work-plugins) sets out rules by app type:

- User-level OAuth apps must use `me` instead of `userId`; otherwise the result is an invalid token error.
- Server-to-Server OAuth apps must not use `me` and must provide the actual `userId` or email.
- Account-level OAuth apps can use either `me` or `userId`.

Since her helper is a user-level OAuth app, she replaces the ID with `me`. A Server-to-Server app does the opposite and names the host explicitly, as in `https://api.zoom.us/v2/users/HOST_USER_ID/meetings`.